**Q: Which tools come with the Zoho WorkDrive connector for Claude?**

Four tools appear on the Claude marketplace listing for the Zoho WorkDrive MCP connector, which lets AI assistants manage WorkDrive files and folders using natural language. Their exact names are:

- `ZohoMCP_executeTool`
- `ZohoMCP_getFeatures`
- `ZohoMCP_getSchema`
- `ZohoMCP_listTools`

All four share the `ZohoMCP_` prefix, followed by `executeTool`, `getFeatures`, `getSchema` or `listTools`. None of the listed names refers to a specific file action such as uploading or sharing, although the listing describes the connector as able to search, access, organize, upload, and manage files and folders across WorkDrive.